**First time using Claude from Go. How do I turn a function into something the SDK can run for me when Claude asks for it?**

Call `toolrunner.NewBetaToolFromJSONSchema` with three arguments: the tool's name, its description, and a handler function. It returns the tool and an error. The tool is meant for the Go SDK's tool runner (beta), which executes tools when Claude calls them. The handler receives a context and your input type (here `SearchDocumentsInput`, which has a `Query` field), and it returns an `anthropic.BetaToolResultBlockParamContentUnion` plus an error.

```go
searchDocuments, err := toolrunner.NewBetaToolFromJSONSchema(
	"search_documents",
	"Search documents for relevant information.",
	func(ctx context.Context, input SearchDocumentsInput) (anthropic.BetaToolResultBlockParamContentUnion, error) {
		return anthropic.BetaToolResultBlockParamContentUnion{
			OfText: &anthropic.BetaTextBlockParam{
				Text: fmt.Sprintf("Found 3 documents matching: %s", input.Query),
			},
		}, nil
	},
)
if err != nil {
	log.Fatal(err)
}
```